Client authentication settings and permissions sit outside Anthropic's review on a live Linked billing app, part of the Claude Platform OAuth beta. Editing either one doesn't send the app to review. The edits that do are changes to the app's name, logo, homepage, or redirect URIs. For an organization with invoiced billing, where Anthropic invoices it for API usage, even those four go through without a review.